**Q: Daily, weekly or monthly actives: how do I pick the one that matters?**

Match the timeframe to how often people use the product. That is the guidance in the metrics-review skill of Anthropic's product-management plugin, which lists the choice of timeframe as a key decision for active-user counts. DAU (daily active users) fits daily-use products such as messaging and email. WAU (weekly active users) fits weekly-use products such as project management. MAU (monthly active users) fits products used less frequently, such as tax software and travel booking. Each one counts unique users who perform a qualifying action within that period.